**All the middleware examples I find for Claude are Python. I maintain Go, PHP and Rust code, so what do I type in those?**

Each Anthropic SDK has its own spelling for two operations: forwarding the request to the next handler, and registering middleware (functions that intercept requests and responses) at client creation.

In Go, forward with `next(req)` and register with `option.WithMiddleware(first, second)`. PHP forwards with `$next($request)` and registers with `'middleware' => [$first, $second]`. For Rust, the forwarding call is `next.run(request)`, and registration chains a call per middleware: `.middleware(first).middleware(second)`.

The logic carries over from the Python examples. Lines before the forwarding call run as the request goes out, and lines after it run as the response returns.